**`fastModePerSessionOptIn` in Claude Code managed settings**

`fastModePerSessionOptIn: true`, when an organization deploys it through Claude Code managed settings, requires per-session opt-in to fast mode, the high-speed configuration with higher per-token cost.

```json
{"fastModePerSessionOptIn": true}
```

Under this setting, `/fast on` is accepted only in an interactive terminal session. Anywhere else the command is refused, and the user sees "Fast mode has been disabled by your organization".